**Can a plugin lint files after Claude changes them?**

*I'd love my Claude Code plugin to run our linter automatically whenever Claude writes or edits a file. Could someone show me what the hook file should contain?*

Put a `PostToolUse` hook in the plugin's `hooks/hooks.json`, with a matcher for the `Write` and `Edit` tools:

```json
{
  "hooks": {
    "PostToolUse": [
      {
        "matcher": "Write|Edit",
        "hooks": [{ "type": "command", "command": "f=$(jq -r '.tool_input.file_path') && npm run lint:fix -- \"$f\"" }]
      }
    ]
  }
}
```

The command uses `jq` to extract `.tool_input.file_path` into the variable `f`, then passes that path to `npm run lint:fix`. The file's top-level `hooks` object has the same format as the `hooks` object in `.claude/settings.json`. To try it, load the plugin and ask Claude to edit a file.